`$runner->getParams()` reads the state of the PHP SDK's tool runner, a beta Claude API helper that runs requested tools and manages the conversation. Its two counterparts for writing are `setMessagesParams()` and `pushMessages()`. Calling either setter inside `foreach ($runner as $message)` tells the runner to skip its automatic append, the step that normally adds the assistant message and tool results to the history. The conversation then continues from the modified state.

```php
foreach ($runner as $message) {
    $current = $runner->getParams()['maxTokens'];
}
```